**Q: What do I actually add to my Windows code so Zoom Video SDK events reach my handlers, and can I skip it in a small test program?**

Add a message loop built from `PeekMessage`, `TranslateMessage` and `DispatchMessage`, and run it on the same thread that calls `joinSession()`. The Windows Video SDK troubleshooting guide in the Zoom plugin for Claude gives this as the fix for callbacks that don't fire and says of it, "This is NOT optional." Even its minimal test program includes the loop, because the SDK delivers callbacks as messages posted to the thread's queue. The core, repeated inside an outer loop, looks like this:

```cpp
MSG msg;
while (PeekMessage(&msg, NULL, 0, 0, PM_REMOVE)) {
    TranslateMessage(&msg);
    DispatchMessage(&msg);
}
```